A supplier's delivery to a pump manufacturer is running late on the same morning that a customer phones to ask for a shipment sooner than usual. The plant manager wonders whether one tool could help purchasing, planning and the order desk together.

Infor Industry AI for Claude, a plugin in the Claude marketplace for Infor M3 users, covers work for each of these desks. For the buyer, it offers a morning view and an impact analysis for delayed purchase orders (POs). For the production planner, it shows at-risk manufacturing orders along with fixes. For the customer service rep, it handles rush orders.

In this plant, the late delivery falls under delayed-PO impact analysis, and the phone call is a rush order. According to the listing, all of this uses live M3 data, every change needs an explicit yes, and the M3 connector (M3 BE MCP) is required.